A single letter that answers a Data Subject Access Request (DSAR) on day 45 counts as a process failure, even when its substance is right, under the approach in Anthropic's claude-for-legal privacy-legal plugin. The stated reasoning is that most regimes require or expect a prompt acknowledgment that stands apart from the full answer. The acknowledgment therefore has a target between the day of receipt and 3–5 days after it, and the substantive response follows by the statutory deadline. The plugin's dsar-response skill calls this the "two-letter rule."